**Handover memo: the board-game rules helper (Claude Java SDK, Claude Opus 5.6)**

You are inheriting a small Java service that answers questions about rulebook PDFs. Its request has two parts worth knowing.

The system prompt is long and fixed, so it is marked for prompt caching with a one-hour lifetime. The rulebook and the player's question share one user message.

```java
MessageCreateParams params = MessageCreateParams.builder()
    .model("claude-opus-5-6")
    .maxTokens(16000L)
    .systemOfTextBlockParams(List.of(
        TextBlockParam.builder()
            .text(longSystemPrompt)
            .cacheControl(CacheControlEphemeral.builder()
                .ttl(CacheControlEphemeral.Ttl.TTL_1H).build())
            .build()))
    .addUserMessageOfContentBlockParams(List.of(
        ContentBlockParam.ofDocument(doc),
        ContentBlockParam.ofText(TextBlockParam.builder().text(question).build())))
    .build();
```

If you want a shorter lifetime, `.ttl(...)` takes `TTL_5M` as well, and the call itself is optional. Should you later add tools, `Tool.builder()` has its own `.cacheControl(CacheControlEphemeral)`, and `MessageCreateParams.Builder` offers a top-level one. After any such edit, read `response.usage().cacheReadInputTokens()` and `response.usage().cacheCreationInputTokens()` to see whether caching is working.

The variable `doc` is a `DocumentBlockParam`, and the service builds it differently depending on where the rulebook lives:

```java
// a player uploaded the PDF, and we hold it as base64
DocumentBlockParam.builder()
    .source(Base64PdfSource.builder().data(base64String).build())
    .build();

// the publisher hosts the PDF
DocumentBlockParam.builder()
    .source(UrlPdfSource.builder().url("https://...").build())
    .build();

// the rulebook is already stored in the Files API
DocumentBlockParam.builder().fileSource(id).build();
```

Notice that the first two go through `.source(...)`, whereas a Files API file ID has its own method, `.fileSource(id)`. None of the three sets `.title(...)`, which is allowed because a title is optional. Add one, such as the game's name, if you want the document labeled.